**Q: Walk me through marking an existing user profile for EFS in the Claude Console. Anything easy to get wrong?**

Sign in as an Organization Admin, go to the User profiles page at platform.claude.com/user-profiles, open the customer's profile, and turn on **EFS eligible**. For a customer with no profile yet, follow **Add user profile** on the same page.

The easy mistake is the list version. **Eligibility list version** has the newest Enterprise Frontier Safeguards (EFS) eligibility list preselected. If you matched this customer against an older version, change the selection to that one. One exception to the Console route: a customer who buys API access from you needs a profile created with the API, since the Console can't set `access_type`.